**`assume_role` on `mantle` upstreams of the Claude apps gateway**

`assume_role` became available on `mantle` upstreams of the Claude apps gateway in Claude Code 2.1.318, dated November 4, 2026. The release gave it two purposes. The first is using a role that lives in another AWS account. The second is per-developer AWS cost attribution, which means tying AWS costs to individual developers. This addition concerned the gateway's `mantle` upstreams specifically.